An accountant, Rob, opened a chat with the ghost icon, attached a spreadsheet export, and got a clear explanation of its contents. When he asked Claude to fix the totals with a script and save a corrected file, it couldn't.

The ghost icon starts an incognito chat in Claude Desktop on third-party platforms (3P), available in version 20.10192.0 or later when the administrator sets `incognitoChatsEnabled` to `true`. In this kind of chat, Claude can read the files that the user attaches. It can't create or change files or artifacts, and it can't run code.

For the corrected file, Rob sends his request from the home screen without **Use incognito**. With Unified Claude on, that message starts a task, in which Claude can create and change files in folders he attaches. On a device without Claude's virtual machine, tasks come without shell commands.